**Raw data uploads for impact reports**

Raw data, meaning the actual source records and not a pre-summarized report, is the better upload when Claude writes an impact report. Claude can handle messy spreadsheets, incomplete datasets and varied formats. With the source data, it can spot trends, calculate metrics and create visualizations the user might not have considered. An organization with 500 rows of participant outcomes should upload all 500, because the complete dataset can reveal patterns that would not be visible in samples.